**Q: Most of our staff have never touched AWS. I assumed that seeing individual users in CloudTrail means installing the AWS CLI on every laptop for Claude Desktop on 3P. Is that right?**

A: No. Claude Desktop on 3P offers in-app AWS sign-in for Amazon Bedrock, which is meant for exactly this case: a broad rollout to users without AWS tooling. You configure it with the `inferenceBedrockSso*` keys. Users then sign in through AWS IAM Identity Center from inside the app, and CloudTrail gets per-user identity.

The AWS CLI is not required, and there is no other per-device prerequisite. The approach that does need AWS CLI v2 on each device is the named profile (`inferenceBedrockProfile`), which is aimed at developers who already use the CLI.